A `null` stop reason at the start of a Claude Messages API stream says nothing about how the response will finish; that is simply the value `message_start` carries. Since tool calls should be run only when the stop reason is `tool_use`, a client has to wait for the event that reports it. An example `get_weather` stream sends that value together with an output token count of 89, just ahead of `message_stop`. The event to watch is `message_delta`.